Token counts in a farm irrigation planner run higher than the visible chat would suggest. The app has Claude reason about soil and rainfall, and it sends earlier replies back each turn, reasoning included.

Claude prompt caching explains the gap. Thinking blocks, which carry that reasoning, cannot be marked directly with `cache_control`, but those in previous assistant turns can be cached alongside the surrounding content. When they are read from the cache, they count as input tokens.

To keep hits coming, the app should return thinking blocks unchanged: blocks that the receiving model can read, passed back as they were, keep the cache intact. If the API drops a thinking block that is not preserved on a request, that request's cached prefix changes from the block's position onward. Only the messages cache is invalidated in that case; the tools and system caches remain valid.